The Board Consent Drafter is an agent in the `corporate-legal` plugin of Anthropic's Claude for Legal that drafts unanimous written consents in house format, with precedent search. The same plugin holds the Material Contracts Schedule Builder, which builds the disclosure schedule from diligence findings against the purchase-agreement threshold. Consents and schedules alike are drafts that an attorney must review. The first command below runs the Board Consent Drafter and the second runs the schedule builder.

```
/corporate-legal:written-consent
/corporate-legal:material-contract-schedule
```